**When a request count means execution spans**

Sandbox and code-execution events are tallied differently from ordinary traffic in the Claude API's token usage report: the count is of execution spans, not HTTP calls. Such rows come through with `product: null`. For other rows, the same figure is the number of API requests the row covers. The field in question is `usage.requests`, typed as a number or null, returned by `GET /v1/organizations/analytics/usage`. That endpoint is in beta, and organizations with HIPAA readiness enabled receive a 400 error from it.